A business owner is supposed to see what a Zapier connection will cost before anything is built. The estimate rests on how Zapier charges, which is per task, with each `execute_zapier_*_action` call that runs counting as roughly one. Both the billing description and the estimate-first requirement appear in the Zapier reference file, `use-zapier.md`, that Anthropic's Small Business plugin supplies for its build-connector skill.